**Q: In lead-triage's HubSpot scoring, a lead with the right industry but no headcount on file beats one with the right headcount but no industry, correct?**

No, it's the reverse. The lead-triage skill in Anthropic's Small Business plugin scores company fit against the ideal customer profile (ICP), and it gives more for a size match than for an industry match. A lead whose size matches the ICP while its industry is unknown earns 15 points. A lead whose industry matches while its size is unknown earns 12. The full 25 points go to a lead where industry and size both match the ICP. At the bottom, a lead gets 5 points when neither matches or when both are unknown.